**Q: What does Code Mode in Claude Code actually do?**

Code Mode is an experimental Claude Code feature in which Claude takes related tool calls and combines them into one piece of JavaScript. According to Anthropic's changelog entry of November 23, 2026, this approach suits jobs that need many tool calls. The example Anthropic gives is an edit repeated across files, where the related calls can be grouped into the same script. That entry announced the feature for Claude Code terminal sessions on Amazon Bedrock, Google Cloud's Agent Platform, Microsoft Foundry, and Claude Platform on AWS. Code Mode has to be turned on before Claude works this way.